**Q: We keep adding new connectors to our Claude Enterprise org. Do I really have to reopen every custom role and set a permission each time one gets added?**

No. Open the role under Organization settings > Roles, go to the Connectors tab, and look at the **All connectors** row at the top of the list. The level you pick there becomes a baseline for every connector at once, and it also covers any connector your organization adds later. The intended workflow is to use that row as the role's default and then override the individual connectors that need something different. For example, you could set All connectors to "Needs approval," so members confirm each call, and then lower one specific connector to "Blocked" on its own row.